**Q: Something is crawling my site and calling itself ClaudeBot. How can I tell whether it really comes from Anthropic?**

Look at the source IP address of the requests. Anthropic provides a list of IP addresses for its web crawlers, and when a crawler's source IP appears on that list, it indicates that the crawler is coming from Anthropic.

Use the list to identify traffic, not as a blocklist for opting out. Blocking those addresses gets in the way of Anthropic reading your robots.txt file, so it may not work correctly or persistently guarantee an opt-out. To stop ClaudeBot, Claude-User or Claude-SearchBot from crawling, edit robots.txt instead.